**Q: Want a quick history of one agent: every revision and when it changed. Claude Managed Agents, Java. Is there a call for that?**

Yes. Revisions are called versions, and the Java SDK lists them under `client.beta().agents().versions()`. Pass the agent ID to `list`, then call `autoPager()` and loop over the result:

```java
for (var version : client.beta().agents().versions().list(agent.id()).autoPager()) {
    System.out.println("Version " + version.version() + ": " + version.updatedAt());
}
```

Each entry gives you `version.version()`, which identifies the version, and `version.updatedAt()`, which tells you when it was updated. The history exists because Managed Agents (beta) treats the agent object as immutable per version: every update that changes the agent adds a new version to this list.